**How to test a Managed Agents deployment before its schedule takes over**

A scheduled deployment in Claude Managed Agents (beta) starts an agent session at each cron firing. You don't have to wait for Friday evening to learn whether a weekly job works, because a manual run creates a session immediately. The steps use the Python SDK, which sets the `managed-agents-2026-04-01` beta header for these calls, and assume `deployment` is the object returned when you created the deployment.

1. Pause the deployment so that no scheduled trigger fires during the test. Its `paused_reason` becomes `{"type": "manual"}`. Any session that is already running carries on.

```python
client.beta.deployments.pause(deployment.id)
```

2. Trigger a manual run, which is allowed on a paused deployment. The HTTP form is `POST /v1/deployments/{deployment_id}/run`.

```python
client.beta.deployments.run(deployment.id)
```

3. Find the result by listing runs. The record for your test has `trigger_context.type: "manual"`. Don't wait for a `deployment_run.*` webhook event: those are sent for scheduled runs only, never for manual ones.

```python
for run in client.beta.deployment_runs.list(deployment_id=deployment.id):
    print(run.created_at, run.session_id or run.error.type)
```

4. Once the session looks right, unpause.

```python
client.beta.deployments.unpause(deployment.id)
```

Unpausing clears `paused_reason`, and the schedule picks up at its next occurrence. If the test stretched across a scheduled time, that firing is not made up afterwards.

From this point you can follow the job without polling. Each scheduled run's outcome (started, succeeded or failed) arrives as a `deployment_run.*` webhook event, and changes to the deployment itself, pausing and unpausing among them, arrive as `deployment.*` events.